When a deck or design from Claude comes back without your brand, check the chip beneath the message box. The words No design system there mean none is selected, which is also the state you get on purpose by clearing every checkbox. Pick the one you want from + > Design system. Teammates can skip this step when their organization has a default design system, since it comes preselected for new decks and designs, although an earlier choice made on the same device stays in place. Claude's design systems are a beta on Pro, Max, Ultra, Team and Enterprise.